A general manager approved the shop's hourly labor figure during setup, and no environment variable is set for it. Reviewing a costed job later, she wants to know where the number is fetched from and how her approval will be shown.

Skills in the Claude for Manufacturing plugin look for a confirmed rate in the plant's rates file. This is the `## Plant rates` block at the `rates_path` returned by `plant_setup.py find`, brought in from the private `Plant rates: <company>` page. For an older profile, they read the profile's own `### Commercial rates` section instead.

A confirmed rate prices the job with no label, unlike a placeholder. The skill cites it as *"plant profile, confirmed by <name> on <date>"*, so the name of whoever gave the rate and the date travel with it.